Adding a control to an audit is the action named by the tool `action__ADD_CONTROL_TO_AUDIT`. Two neighboring tools name framework actions: `action__ADD_CONTROL_FRAMEWORK_MAP` for a control-framework map and `action__ADD_FRAMEWORK_PRINCIPLE` for a framework principle. These control, framework and audit tools are on the Claude marketplace listing for Sprinto, found at claude.com/marketplace/plugins/sprinto-mcp-plugins, which is meant to help authorized organization users.